**Q: I'm auditing an old Anthropic PHP SDK pin. When did token budgets, cache diagnostics and the newer code execution and web fetch tools land?**

These are the Anthropic PHP SDK releases to compare your pin against:

- 0.16.0 (2026-04-16): token budgets and `user_profiles`
- 0.22.0 (2026-05-13): the cache diagnostics beta
- 0.30.0 (2026-06-18): the `code_execution_20260120` tool
- 0.31.0 (2026-06-24): `system.message` streaming events
- 0.32.0 (2026-06-29): the 20260318 web fetch tool

Cache diagnostics later left beta. Version 0.52.0 (2026-09-28) reported it as generally available (GA), with `diagnostics` on `Message` and `MessageCreateParams`. The dates in the tool names are earlier than the SDK releases that added them, so go by the version numbers above.